**Looping over every message batch in Java without handling pages**

Listing message batches through the Claude API returns paginated results, but a Java developer can treat them as one sequence. The Anthropic Java SDK requests further pages automatically while the code reads items, either through a Stream or a for-each loop:

```java
BatchListPage page = client.messages().batches().list();

page.autoPager().stream().limit(50).forEach(batch -> System.out.println(batch));

for (MessageBatch batch : page.autoPager()) {
    System.out.println(batch);
}
```

Both forms start from the page's `autoPager()` method.